**We use the Entra broker for gateway sign-in in Claude Desktop. If the broker is missing on a machine, can sign-in carry on some other way?**

Yes, with `browserFallback` in the `inferenceGatewayOidc` object of Claude Desktop on third-party (3P). With the broker flow, it lets sign-in continue in the system browser if the OS broker is missing or reports a fault. Register the redirect URIs of both flows, and leave `resource` unset.

After a fallback, the app stores any refresh token that the identity provider returns. The fallback isn't guaranteed to succeed, because a Conditional Access policy that checks the device can refuse the browser sign-in. The parent key is deprecated in favor of `inferenceIdpOidc` but keeps working.